Support staff at a genealogy service want a small command-line script: give it a job's ID and it prints whether Claude's family history booklet passed review. Opening a live connection for a one-line answer feels like too much.

The booklets are outcomes in Claude Managed Agents (beta), goals that a separate grader scores against a rubric. With the Python SDK, retrieve the session and loop over `outcome_evaluations`:

```python
session = client.beta.sessions.retrieve(session.id)
for ev in session.outcome_evaluations:
    print(f"{ev.outcome_id}: {ev.result}")  # outc_01a...: satisfied
```

`ev.outcome_id` identifies the outcome and `ev.result` holds the grader's verdict. No streaming is involved, as this is the alternative to watching for `span.outcome_evaluation_end` events. The SDK sets the `managed-agents-2026-04-01` beta header automatically on all `client.beta.sessions.*` calls, so the script needs no extra header for this request. A result of `needs_revision` means the work is still in progress.